The default TTL (time to live) for prompt cache entries in Claude Managed Agents (beta) sessions is 5 minutes. Turns that follow one another inside that window benefit from cache reads, and cache reads reduce per-token cost. A session's `usage` reports the tokens read from the prompt cache in the field `cache_read_input_tokens`.